Should a Claude Managed Agents client read session events with its own HTTP code or through the SDK? The SDK is the preferred route. Hand-rolled polling has to enforce its own deadline at the loop level, because read timeouts in Python's `requests` and `httpx` are per-chunk and not total. The SDK offers one method for streaming and one for listing a session's events:

```
sessions.events.stream()
sessions.events.list()
```